**Q: Shared doc in Claude: can my teammates tell who else is in there, or is that visible only to me as the creator?**

Your teammates can see it too. Anyone you add to a shared doc artifact in Claude, meaning a document that Claude created from a chat and that you then shared, can see who else is active. They also see the comments and changes that other people make.

If you add three colleagues to a weekly priorities doc, each of them can tell which of the others are active and can follow the comments and edits from the rest of the group. What you can make and share in Claude depends on your plan.